The maker of a coffee-roasting log has split a chat into an old part and a recent part. What remains unclear is how a Messages API call becomes a request for a summary instead of another reply.

One field does it in keep-tail compaction on Claude Platform: `"compaction": { "type": "summarize" }`, written `compaction={"type": "summarize"}` in the Python SDK. It travels with the older messages only:

```json
{
  "model": "claude-opus-5-6",
  "max_tokens": 16000,
  "messages": [
    { "role": "user", "content": "Help me plan a light roast." },
    { "role": "assistant", "content": "Start by noting the bean origin and batch size." }
  ],
  "compaction": { "type": "summarize" }
}
```

Because the feature is in beta, this request carries the `compact-2026-09-04` header. The same header is needed on the following request too, the one that sends the returned block, the kept turns and the new `user` message.